The "bad change escaped" counter is one of three weekly operational metrics in Anthropic's On-Call Kit, a reference implementation for Claude-assisted incident triage. It counts whatever a team's equivalent is of "PRs reverted because a bad merge got through", and it is trended on a dashboard that humans already look at. The kit's `eval/replay.md` treats it as the north-star number, since it measures whether faster triage is actually protecting the system.